Claude Fable 5.1 can be prompted to batch its independent tool calls, that is, to request them together in one response, with a one-sentence nudge. In a Claude API agent loop, the sentence goes at the end of the current request:

```text
First privately list what you need next; then request every item that doesn't depend on another's result in this one response.
```

It addresses coding and computer-use loops, where Claude Fable 5.1 might otherwise make a single call per turn when the next calls are only implied by the task.